**Q: Do I have to write a route for that `.well-known` metadata document clients fetch from a protected MCP server? I'm using Python.**

You can skip that route. The Model Context Protocol (MCP) Python SDK serves the Protected Resource Metadata (PRM) document itself. PRM is what a client requests from the MCP server after a `401` to learn `authorization_servers` and `scopes_supported`. The SDK builds the document from the `AuthSettings` object you pass as the `auth` argument of `MCPServer`, so those settings are the place to configure it.

For the MCP authorization guide's example server, which runs at `http://localhost:3000/mcp`, the document is served at this path:

```text
/.well-known/oauth-protected-resource/mcp
```